An industrial design firm is building a brainstorming tool on Claude's most capable models. Its infrastructure lead prefers that stored copies of conversations sit in the firm's own cloud account, next to the rest of its data.

Enterprise Frontier Safeguards (EFS) is the feature to consider. EFS is Zero Data Retention (ZDR) for eligible organizations that use Claude's most capable models. Under it, Anthropic does not retain prompts or responses. Encrypted copies of both, known as Sealed Safety Data, are delivered to a bucket in the customer's own cloud account.

EFS launched in beta on November 23, 2026, on three platforms: Claude Platform, Claude Platform on AWS, and Claude Models on Google Cloud (Anthropic managed). Eligibility is a condition, and the EFS setup guide explains how to get access.